A strategic account director has a few minutes before his first call. He wants to see at a glance which customers are in trouble, where he may need to bring in an executive, and how much of the week is booked.

The Common Room plugin's weekly-prep-brief skill puts that information at the top. In its final step, Claude compiles one document sorted by meeting date and time and opens it with a week overview. The overview flags accounts with urgent signals, namely at risk, trial expiring or expansion opportunity. It also flags meetings needing special preparation or executive involvement, and gives the external call count with estimated time. The template sizes it like this:

```
## Week Overview
[2–4 bullets: key themes, flagged priorities, call count]
```

The individual meeting entries follow it.